An infrastructure lead at a ticketing company is spreading Model Context Protocol (MCP) servers over several regions. Her design notes still assume each client must keep returning to the same server instance, and she wants to compare outage planning with peers.

That assumption comes from before MCP's stateless protocol core, which arrived in the 2026-07-28 release. The stateless core enables horizontal scaling without sticky sessions, meaning instances can be added without binding clients to one of them.

For the remaining questions, the MCP Enterprise Interest Group has a scalability and resilience scope about running MCP at enterprise scale across regions and availability zones. Its focus is failover, load distribution, and reliability for mission-critical deployments. She can bring requirements in those three areas that the protocol does not yet address.